The synthesize-research skill in Anthropic's product-management plugin regards quotes from research participants as powerful evidence. Its tips direct Claude to include them generously in a synthesis of interviews, surveys and feedback. There is a condition on how they are credited: each quote is attributed to the type of participant who said it, and the participant's name is not used.